**`SubagentStart` and `SubagentStop`**

`SubagentStart` and `SubagentStop` are a pair of hook events in the Claude Agent SDK, supported in both Python and TypeScript. The SDK runs a `SubagentStart` callback on subagent initialization, which lets an application track parallel task spawning. It runs a `SubagentStop` callback on subagent completion, which lets an application aggregate results from parallel tasks.